One agent's runaway build ate most of a shared machine's memory, and the sysadmin assumed sandboxes came with caps. In the claude-quickstarts NVIDIA OpenShell demo they do not: no limit on CPU, memory or disk is set. To add limits, he can use `SANDBOX_CREATE_ARGS`, a variable whose contents `on-work.sh` adds as extra flags to `openshell sandbox create`. The `--cpu` flag adds a CPU limit and `--memory` adds a memory limit; those two flags do not address disk.

There is a trap to check first. Rootless Docker without cgroup delegation accepts both flags and enforces neither, so on such a host the sandbox is created without complaint while remaining unlimited.